A furniture retailer reaches its inventory MCP server through an MCP tunnel in Claude Enterprise. Its sign-in page is public, and the developer wants Claude to exchange tokens at a separate public host that the company also owns.

The **Tunnel OAuth configuration**, the connector setting that holds the OAuth URLs, permits public URLs only within limits. **Token endpoint** and **Registration endpoint** can take a public `https://` URL that Claude can reach, as long as its origin (scheme, host, and port) equals that of **Authorization endpoint**. With `https://sso.example.corp/authorize` as the sign-in URL, a public token URL has to be on `https://sso.example.corp`.

The only other accepted location is under `tunnel.anthropic.com`. The limit exists because Claude sends the token exchange and the client credentials to these URLs. The separate host won't be accepted directly, so the developer uses the sign-in origin or a route's tunnel hostname.